**Minimal Python to list recently updated Safety Cases?**

*Just the client setup and the call, please.*

This uses Anthropic's Python SDK and the beta Safety Cases API, which belongs to the Compliance API. `ANTHROPIC_ADMIN_KEY` holds a Console Admin API key created while the API was available to your organization:

```python
import os
import anthropic

client = anthropic.Anthropic(api_key=os.environ["ANTHROPIC_ADMIN_KEY"])

cases = client.beta.compliance.review.cases.list(
    updated_at_gte="2026-11-23T18:15:34Z",
    order_by="updated_at",
    order="asc",
    limit=100,
)

for case in cases:
    print(case.id, case.status.type, case.updated_at)
```

The `for` loop fetches further pages by itself, so `limit` controls how many Safety Cases arrive per page and doesn't bound the total. On Claude Platform on AWS or Claude Models on Google Cloud (Anthropic managed), use your own credentials and base URL instead.